Evidence mapping in a civil element chart waits until the user has confirmed the list of elements. Outside Delaware, New York and California there is an extra question, whether the local pattern instruction adds, drops or rewords any element, and the user's version replaces the baseline if it does. Claude works in this order under the civil mode of the `claim-chart` skill, found in the litigation-legal plugin of Anthropic's claude-for-legal repository.